To hear about a possible change in a customer's Enterprise Frontier Safeguards (EFS) status before the next scheduled check, a platform uses an organization webhook endpoint. This option exists on Claude Platform alone, and organizations with approval to offer EFS can usually skip the access request. Claude Console users pick **Program status updated** for the endpoint. API users add an entry to `enabled_events` (Java and PHP: `enabledEvents`; C# and Go: `EnabledEvents`), and that entry is `user_profile.program_status_updated`.